A third-party platform that wants to offer Claude to paying customers can skip building metering and invoicing if Anthropic hosts the approval flow and the billing. In that setup the platform's part is to send requests, while end customers are billed by Anthropic. A faster launch is the benefit Anthropic claims for this model, which is linked billing, a beta feature of the Claude Platform.